**Q: Where does the entity-compliance skill actually save its data? I'd like to open the file myself.**

The entity-compliance skill, part of the corporate-legal plugin in Anthropic's claude-for-legal repository, keeps its tracker in one YAML file:

```
~/.claude/plugins/config/claude-for-legal/corporate-legal/entities/compliance-tracker.yaml
```

When you open it, the comment lines at the top show a title, the generated and last-updated dates, and a disclaimer:

```yaml
# Entity Compliance Tracker
# Generated: [date]
# Last updated: [date]
# Disclaimer: deadlines are reference only — confirm with registered agent or Secretary of State
```

That disclaimer covers the filing deadlines recorded below it. A due date in `compliance-tracker.yaml` is a reference, and it needs confirming with your registered agent or the relevant Secretary of State before you rely on it.